# DevExpress Office & PDF File API: An Overview

DevExpress Office & PDF File API is a plugin in the Claude marketplace. It supplies a set of DevExpress Office File API skills, and its stated purpose is headless .NET document automation, meaning .NET code that produces and processes documents programmatically instead of through a user interface.

The marketplace listing names ten areas that the skills cover:

1. Spreadsheet
2. Word Processing
3. Legacy PDF
4. New PDF (CTP)
5. Presentation
6. Barcode
7. Unit Conversion
8. Excel Export
9. Zip
10. AI-Powered Extensions

PDF appears twice in that list, once as a legacy area and once as a new one that carries the label CTP. Spreadsheet and Excel Export are also named separately.

Besides the skills, the plugin includes a component called Dxdocs. The listing describes it by its connection: Dxdocs connects to `api.devexpress.com`.

The Presentation area shows what an individual skill looks like. Its identifier is `devexpress-office-file-api-presentation`, and it is for building .NET applications with the DevExpress Presentation API. That API creates PowerPoint presentations, reads them, modifies them and exports them, all programmatically and without Microsoft Office. A developer who wants a .NET application to generate a slide deck, or to open an existing deck and change it, is working in the territory of this skill.